**`await using` with V2 sessions**

`await using` is a TypeScript 5.2+ feature for automatic resource cleanup. Applied to a session in the TypeScript Agent SDK's V2 session API, it closes the session automatically when the block exits.

```typescript
import { unstable_v2_createSession } from "@anthropic-ai/claude-agent-sdk";

await using session = unstable_v2_createSession({
  model: "claude-opus-4-7"
});
// Session closes automatically when the block exits
```

Projects on an older TypeScript version, or ones that hit compatibility issues, use manual cleanup with `session.close()` instead. The V2 API is part of Agent SDK 0.2.x and was removed in 0.3.142.